Woodstitch — Human TTS & Voice AI Evals, a plugin for blind human evaluation of text-to-speech audio, has a Claude marketplace listing that says what its tools do and don't do. It names four tools that act on the user's account: `create_eval`, `start_eval`, `cancel_eval` and `delete_file`. The listing also states a limit that covers every tool in the plugin: "No tool sends messages, publishes, or changes access."